Mireille is building a lecture-capture tool in C++ on Windows. Her first frame from a Zoom class arrives, and where she expected red, green and blue values she finds three separate buffers, one much larger than the other two. She wonders whether the data is broken.

The data is fine. The Zoom Windows Meeting SDK delivers raw video in YUV420, also called I420. As the raw video capture guide in the Zoom plugin for Claude explains, this format splits an image into three planes. Y, the luma plane, holds brightness at full resolution. U (Cb) holds blue-difference color at quarter resolution, and V (Cr) holds red-difference color, also at quarter resolution. The large buffer Mireille sees is brightness, and the two small ones carry color. Her code has to treat them as three planes with different sizes rather than as one RGB array.